A support-tooling developer named Aiko is experimenting with agent memory from her terminal. A colleague's handoff note mentions a beta header with a July date and something called dreaming, and she needs to know which build of Anthropic's command-line tool has each.

They arrived in consecutive releases of the `ant` CLI. Version 1.16.0, released on 2026-07-02, added the `agent-memory-2026-07-22` beta header. The date inside the header's name differs from the release date, so Aiko should copy the name exactly. Version 1.17.0, released on 2026-07-10, added API support for dreaming. Installing 1.17.0 or later puts her past both releases. Dreaming gained an option afterward: version 1.23.0 (2026-08-13) added `output_behavior` to dream creation, which chooses between creating a new memory store and updating the input store in place.